**What's the rule of thumb for giving a Claude Managed Agents agent internet tools? And if a job turns out to need them later, what do I change in Ruby?**

Go by the job description. Enable `web_fetch` or `web_search` only when the job, as described, needs the web. A general-purpose or open-ended job keeps both off. If you build such an agent for someone else, tell them how to switch the tools on.

The switch is the `enabled` value in the tool's entry in the `configs` array of the `agent_toolset_20260401` toolset. This version turns on search and leaves fetch off:

```ruby
configs: [
  {name: "web_fetch", enabled: false},
  {name: "web_search", enabled: true}
]
```

Each tool has its own entry, so either one can be enabled separately.